Lucía maintains an internal dashboard for a retail group whose Anthropic organization has about sixty key configurations. Her panel shows only twenty of them, and she suspects that some records were lost.

Nothing is missing. The Claude API's beta List External Keys endpoint (`GET /v1/organizations/external_keys`) returns results in pages, and its optional `limit` query parameter sets how many results one page holds. Left out, `limit` defaults to 20, which explains the twenty rows. The minimum is 1 and the maximum is 100.

```bash
curl "https://api.anthropic.com/v1/organizations/external_keys?limit=100" \
    -H 'anthropic-version: 2026-10-21' \
    -H "Authorization: Bearer $ANTHROPIC_API_KEY"
```

At `limit=100`, sixty external key configs fit on a single page. Should the organization grow past 100, a larger page isn't available, and Lucía's dashboard has to fetch the remainder by passing the response's `next_page` cursor as `?page=`.